**Q: New here. The tool my shop uses isn't among the connectors listed for Anthropic's small-business plugin, so I assume I can't hook it up at all?**

That assumption is mistaken, because the plugin has a path for unlisted tools. Its connector-neutrality file keeps a table of categories (ledger, CRM, mail, payments and so on) with the connectors in each. A connector missing from that table is reached through `build-connector`, which works in two steps: it checks the connector directory first, and otherwise it connects through Zapier. After the connection is made, the tool joins its category as a peer, so skills treat it on equal terms with the connectors that the table already names.